**The `readOnlyHint` annotation**

`readOnlyHint` is a tool annotation in the Claude Agent SDK. Setting `readOnlyHint: true` on a custom tool, a function of yours that Claude can call, lets Claude call tools in parallel. The annotation is meant for tools with no side effects, such as a `get_temperature` tool that only fetches a reading and changes nothing.